**Q: SAML login to Claude already works through Okta on our Enterprise plan. How do I turn on SCIM so accounts sync?**

SCIM provisioning, available on Claude Enterprise plans and eligible Console organizations, is enabled inside the Okta app for Claude:

1. Open the **Provisioning** tab and click "Configure API Integration."
2. Check **Enable API integration**, then enter the SCIM Base URL and API Token from the WorkOS setup flow in Claude's Identity and access settings.
3. Click "Test API credentials" to verify them, then save.
4. Under **To App**, enable **Create Users**, **Update User Attributes**, and **Deactivate Users**.

Afterward, confirm in **Attribute Mappings → To App** that the email attribute maps to `user.email`. SCIM and SAML must use the same Okta field for email.